`us.anthropic.` in front of a model ID is the default behavior of a self-hosted Claude Managed Agents server on the `bedrock` provider. The text becomes `anthropic.` by default once the server uses the `messages` API of Amazon Bedrock, selected through `inference.api`. To put different text before each model ID, set it in `inference.model_id_prefix` (`CMA_INFERENCE__MODEL_ID_PREFIX`), a setting that no provider other than `bedrock` uses.